**Auto-connecting a Zoom Cobrowse agent on page load**

So that a support agent connects as soon as the page opens, the Cobrowse example in the Zoom plugin for Claude fetches a JWT and points the portal iframe at Zoom right away. The JSON POST to the developer's token service identifies an agent with `role: 2`, builds the user ID by adding `Date.now()` to `"agent_"`, and includes a user name. All of this sits in one function called at load, `connectAgent()`.

```javascript
body: JSON.stringify({
  role: 2,
  userId: "agent_" + Date.now(),
  userName: "Support Agent"
})
```

```javascript
// Auto-connect on page load
connectAgent();
```